# Postmortem: a desktop test agent rejected at the first request

**What happened.** A team pointed its UI test agent at Claude Opus 5.5 on the Claude API, which accepts only the `computer_toolset_20260801` version of the computer use tool. Every request came back with an `invalid_request_error` before Claude took a single screenshot.

**The entry that was sent.** Only the `type` string had been updated. The remaining fields were carried over from the earlier tool version:

```json
{
  "type": "computer_toolset_20260801",
  "name": "computer",
  "display_width_px": 1280,
  "display_height_px": 800,
  "display_number": 1,
  "enable_zoom": true
}
```

**Causes.** Any one of the five leftover fields is enough to fail the request.

- `name` is refused because the toolset version determines what its member tools (`screenshot`, `left_click` and the rest) are called.
- The three `display_*` fields are refused because coordinates always refer to the pixels of the screenshots that the application sends back.
- `enable_zoom` is refused because `zoom` is now an ordinary member. It is available from the start, and `"configs": {"zoom": {"enabled": false}}` is the way to remove it.

**Fix.** The team wanted zoom, so nothing needed to replace the deleted fields:

```json
{ "type": "computer_toolset_20260801" }
```

This is a complete entry. Only `type` is required. The optional parameters are `configs`, `cache_control` and `allowed_callers`, whose sole permitted value is `["direct"]`, and the rules shared with the browser use toolset apply as well.

**Rejected proposal.** One engineer suggested leaving the old `computer_20251124` entry in `tools` as a fallback. The toolset entry cannot appear in a request that also declares a `computer_20251124` entry, or any other tool named `computer`, so the old entry was deleted.